After a weekend of experiments, a hobbyist game designer has an agent still labeled "My First Agent". She builds a small rename form for herself and needs to know what input the form should refuse.

The label is the agent's `name`, its human-readable name in Claude Managed Agents. It is changed through the beta Update Agent endpoint, `POST /v1/agents/{agent_id}`:

```json
{
  "name": "Quest Dialogue Writer"
}
```

Her form should enforce two rules. The name must be non-empty, and its maximum length is 256. A name also cannot be cleared, which sets it apart from `description` and `system`, where an empty string or null removes the value. When the form's field is left blank, the form should omit `name` from the request, which preserves the current name.